The `research-start` skill in Anthropic's legal-clinic plugin for law school clinics takes the legal issue as its argument. The skill file gives this invocation as an example:

```
/legal-clinic:research-start "habitability defense to nonpayment eviction in [State]"
```

It is meant for three situations: a student asks where to start researching, a student wants a research roadmap for an issue, or a student needs the gaps in existing research identified.